Both kinds of fallback on Claude Platform, server-side (retried inside the API) and client-side (retried by the SDK), deliver the replacement answer through the existing stream. After a safety classifier refuses the first model's response, the events of the second model are appended to the stream that is still open. The limits on Claude Haiku 5.5 apply here: server-side fallback is unavailable, and client-side fallback retries only some refusals in a stream.